Readers of the morning-plant-pulse Operations page are meant to see what was assumed and where comparisons came from. So each assumption appears in the freshness banner or the run notes, and a comparison of this week with last carries the label "from this run's exports, not stored history", except when stored records were read. Those rules attach to `context` and `week_over_week`, which sit beside `freshness`, `normalizations`, `today`, `periods`, `downtime`, `data_problems`, `exceptions`, `lockout`, `diagnoses` and `checks`. Together these keys make up `pulse_model.json` in Anthropic's Claude for Manufacturing plugin.